Switching to the Proactive output style in Claude Code leaves your permission mode unchanged. Proactive has Claude begin work immediately and make reasonable assumptions about routine decisions, but the permission mode is still what decides which tool calls run without asking you. As a result, permission prompts appear the same way after the switch as they did before it.